**Timeline: The Supermetrics Claude Connector**

Supermetrics builds marketing data infrastructure, and its Claude connector lets marketers work with campaign data by talking to Claude. The stages below come from Anthropic's case study of the company.

**Internal testing.** Supermetrics held itself to its accuracy standard first and pointed Claude at its hardest internal problems. The hardest was the company's monolith, a code base for realtime data crunching that had accumulated over years. CTO Duleepa Wijayawardhana said Claude could be used against this very custom monolith "with a fair amount of accuracy."

**February launch.** The connector launched in February, and its active users then grew an average of 250% month over month. Founder and co-CEO Mikael Thuneberg commented: "Our Claude product has gained popularity faster than anything we've launched before."

**Agency adoption.** At Layer, a Norwegian agency of 25 people, client reports that had needed 10 hours of manual spreadsheet work dropped to 20 minutes. Of those, 17 went into placing the finished data in the client's Google Sheet. Annual media plans became standard practice because Claude pulls historical cross-channel results straight into Layer's templates.

**Supermetrics Studio.** A recent release at the time of the case study, Studio turns the same marketing analysis into something clients can share and edit.

**Planned next.** Supermetrics intended to give customers the ability to monitor performance across every channel, form recommendations and act within guardrails the marketer sets, rather than Claude waiting to be asked. Thuneberg called this "the expansion from insight to action we've been building toward."